**Granting a route also grants its beta variant**

When an administrator on Claude Platform on AWS allows a principal to upload files through `POST /v1/files`, the grant extends to beta variants of that call. The action involved, `CreateFile`, authorizes the request whether or not it includes the `anthropic-beta` header. Every route works this way, so the IAM action listed for a route is the only route-mapped action needed for either form of the request.